**Our backend calls Claude Managed Agents with a long-lived API key. Is there a better way for the application to authenticate?**

Yes: Workload Identity Federation, where you can use it. It issues your application short-lived Claude API access tokens, which leaves no long-lived Claude API key around to leak. For a Managed Agents (beta) workload, enable the federation rule in that workload's workspace only. When federation isn't possible for you, fall back to an API key scoped to that one workspace. The scoping matters because anyone able to start sessions in a workspace can reference its vaults. Either credential belongs to your application and should not be handed to the agent, even through a vault.